**My understanding is that with Zoom's Meeting SDK on the web you register event handlers at initialization, before authenticating or joining. Have I got that right?**

You have, according to the Zoom plugin's Web Component View runbook in Anthropic's `knowledge-work-plugins` repository. It gives the lifecycle in four steps:

1. Initialize the SDK and register event handlers.
2. Authenticate the SDK session/token.
3. Join or start the meeting or webinar with role-appropriate credentials.
4. Handle in-meeting events and network/media state updates.

Handler registration therefore belongs to the first step, ahead of both authentication and the join or start call. The runbook asks you to confirm this order as part of its preflight before deep debugging.